**`rejected the Authorization header in its config` in Claude Code**

```text
MCP server "<name>" rejected the Authorization header in its config (update it, then run /mcp to reconnect)
```

Claude Code displays this error for a remote MCP server that has a static `Authorization` header in its configuration, when the server rejects that credential on a tool call mid-session. Update the header value in the place where the server is configured. After that, reconnect the server from `/mcp`.